**Shorter replies in a multi-turn Claude agent**

Shortening replies is a latency change with a side effect in a multi-turn agent on the Claude API. The user sees something different, so the user's next message, and the rest of the conversation, can change too. The effect should be measured on an eval (a set of quality tests) whose user turns respond to what the agent actually replied.